Each value of Voyage AI's `input_type` parameter is tied to a fixed prompt, which is put in front of the input text before embedding.

| `input_type` | Prepended prompt |
| --- | --- |
| `"query"` | `"Represent the query for retrieving supporting documents: "` |
| `"document"` | `"Represent the document for retrieval: "` |

The question "When is Apple's conference call scheduled?", submitted as a query, is consequently embedded as "Represent the query for retrieving supporting documents: When is Apple's conference call scheduled?"